**Is there a reason not to restart the server the moment my clients are stopped? Swapping out the sample server API key on self-hosted Claude Managed Agents.**

Yes: sandboxes need time to save their memory store files. When you replace the sample key (`<pick-a-strong-server-api-key>`, which blocks an upgrade from 0.17.0 or earlier), first stop your clients and any workers of your own. Then wait 1 minute longer than the sandbox idle limit:

| Platform | Idle setting | Default wait |
| --- | --- | --- |
| Kubernetes | `sandbox.idleTimeout` | 6 minutes (31 minutes on 0.15.0 or earlier) |
| Docker Compose | `CMA_SANDBOX_MAX_IDLE` in the running release's `.env` | 2 minutes |

If you changed either setting, take your own value and add 1 minute instead of using the default.